**Permission Confirmation hook pattern**

Permission Confirmation is Pattern 7 in the hook patterns reference of Anthropic's plugin-dev plugin for Claude Code. It is a prompt-based PreToolUse hook with matcher "Bash", and its prompt includes `$TOOL_INPUT.command`. If the command contains 'rm', 'delete', 'drop' or other destructive operations, the prompt says to return 'ask' to confirm with the user. For any other command it says to return 'approve'.

```json
{
  "PreToolUse": [
    {
      "matcher": "Bash",
      "hooks": [
        {
          "type": "prompt",
          "prompt": "Command: $TOOL_INPUT.command. If command contains 'rm', 'delete', 'drop', or other destructive operations, return 'ask' to confirm with user. Otherwise 'approve'."
        }
      ]
    }
  ]
}
```